Priya runs internal tooling at a mid-sized software firm. Her colleagues want one assistant that can reach the company's documents, its business apps and its development setup, and she isn't sure a single assistant can manage that.

Anthropic's guide "Building Effective AI Agents" works through a hypothetical case much like hers: a single research agent configured with the Model Context Protocol (MCP). In the example, MCP is what connects the agent to the various systems, including content repositories, business tools and development environments. The guide uses it to show that one agent, drawing on multiple tools, can handle a relatively complex task. Its sample request asks the agent to research remote work productivity tools that engineering teams are adopting and check whether any correlate with the company's internal productivity metrics.